Message threads are a Claude API feature that uses a `thread` field. A thread does not last indefinitely, since its lifetime is limited. SDK helpers exist for working with message threads. Compatibility is not complete: some features are unsupported with threads, so an integration needs to check the other features it relies on.